`prevent_destroy` appears in `customer-bucket-setup-gcs.tf`, the Terraform file for Google Cloud customer-owned storage in Enterprise Frontier Safeguards (beta), and it must remain there. Two Terraform commands are also off limits for the grants that the file creates: `terraform taint` and `terraform apply -replace=...`. Changing what the file created can lose data or end Anthropic's access to your bucket.